Seven of Kwame's ten test questions came back right. He builds tools that let a language model search a museum's collection records, and he wants to know what happened on the other three.

The report from `evaluation.py`, the harness in the mcp-builder skill of Anthropic's anthropics/skills repository, has per-task results alongside its summary statistics. For every task run against his MCP server, it shows:

- the prompt and the expected response
- the actual response from the agent, meaning the model that attempted the question
- whether the answer was correct, marked ✅ or ❌
- duration and tool call details
- the agent's summary of its approach
- the agent's feedback on the tools

Kwame can find the three entries marked ❌, compare the expected and actual responses, and read the agent's approach summary and tool feedback for each of them.